**Typing the queue statistics response**

*I'm writing a type definition for whatever the Managed Agents work-queue `stats` call returns on a self-hosted environment. I'd guess it's a list of jobs?*

It isn't a list. The call returns one summary object whose `type` is `"work_queue_stats"`, with four more fields:

```
{type: "work_queue_stats", depth, pending, oldest_queued_at, workers_polling}
```

You get that object from `client.beta.environments.work.stats(environment_id)` in the SDK, from `GET /v1/environments/{id}/work/stats` over REST, or from `ant beta:environments:work stats` in the CLI. The call authenticates with `x-api-key` and uses the `managed-agents-2026-04-01` beta header. Make it from outside the worker host, so the agent's tool calls never see your organization-scoped API key.